Plain typed fields cover only part of what a schema may need to say. When a Ruby model for Claude's structured outputs (replies shaped by a JSON schema) has to explain a field, hold a list of one element type, limit a value to fixed choices, or accept alternative types, the Claude Ruby SDK has one feature per need. Explanations go in the `doc:` keyword, lists use `Anthropic::ArrayOf[T]`, fixed choices use `Anthropic::EnumOf[:a, :b]`, and alternatives use `Anthropic::UnionOf[T1, T2]`. Array size limits are keywords of the field's `required` or `optional` line.